Zoom Agentic Search can find work context that is buried deep in meetings, chats and documents, according to its Claude Marketplace listing. Decisions and action items are the two kinds of context named specifically, alongside other work context. The listing gives this capability of the Claude-powered enterprise search product the heading "Surface what’s buried."